Chloe runs the Claude apps gateway for a nonprofit that signs in with Google, and she needs Google to issue refresh tokens. She considered placing a small proxy in front of the login redirect just to add one query parameter.

No proxy is needed. The `extra_auth_params` field in the `oidc` block of `gateway.yaml` appends query parameters, verbatim, to the authorization request sent to the identity provider (IdP):

```yaml
oidc:
  extra_auth_params:
    access_type: offline
```

The same mechanism handles other IdP-specific behavior, such as `domain_hint` for some Entra tenants or `acr_values` for step-up flows.

It cannot override the protocol parameters that the gateway manages itself: `state`, `nonce`, `redirect_uri`, PKCE, `scope`, `response_type`, `response_mode`, and `client_id`. To change the requested scopes, Chloe would use the separate `scopes` field.